**Q: A teammate's notes have `clousre` in a Zoom Contact Center scope for closures. They swear they copied it as written from the Zoom plugin's docs. Did they?**

They did. The granular OAuth scopes reference in the Zoom plugin for Claude (`anthropics/knowledge-work-plugins`) spells the scope for "List the closures' flows" as `contact_center:read:clousre_hour_flow:admin`.

The other closure scopes spell the word `closure`. Closure sets are created, read, updated and deleted with the `closure_hour` resource:

```
contact_center:write:closure_hour:admin
contact_center:read:closure_hour:admin
contact_center:update:closure_hour:admin
contact_center:delete:closure_hour:admin
```

Closures are listed with `contact_center:read:list_closure_hours:admin`, and the closures' queues with `contact_center:read:closure_hour_queue:admin`. Only the flows scope has the `clousre` spelling in that reference.